The user's prompt, the fresh messages sent with a model request, and a tool's result all share one attribute name in Claude Code's beta OpenTelemetry traces: `new_context`. With `OTEL_LOG_TOOL_CONTENT` set, a `claude_code.tool` span records the call's result there, unless the tool is `REPL` or `Poll`, which run Code Mode code and return its output. With `OTEL_LOG_USER_PROMPTS` set, `claude_code.interaction` records the prompt and `claude_code.llm_request` records new user messages and tool results. Every case depends on detailed beta tracing, the debugging mode enabled by `ENABLE_BETA_TRACING_DETAILED=1` and `BETA_TRACING_ENDPOINT`, which interactive CLI sessions get only with organization allowlisting. Values past the content limit (default 60 KB) are cut.